To keep an entire organization's spending below its tier's cap on Claude Models on Google Cloud (Anthropic managed), open the Claude Console at `platform.claude.com/spending/spend-limits`. Have an address ready, because any limit needs one or more recipients for spend limit emails. The value shown at first is the tier's cap; for a tier without a cap, the text is **No limit set**. The setting to change is **Monthly spend limit**.